**Company Explore page missing from Claude's sidebar. Why?**

It may be switched off. Explore, the page for finding artifacts (things made by describing them to Claude) that coworkers share, is on by default for Team plans. On Enterprise it stays off until an owner turns it on in organization settings, so ask an owner if you don't see it. At launch on December 9, 2026, Explore also wasn't yet available to HIPAA-ready organizations. Once it's on, Team and Enterprise users find their company's page by selecting Explore in the sidebar.